`tool_choice` of type `tool` can't name a computer use or browser use client toolset, or any of its member tools, in the Claude Messages API; doing so returns an `invalid_request_error`. The types `auto`, `any` and `none` remain available. Streaming has a related limit: the `fine-grained-tool-streaming-2025-05-14` beta header is rejected with that same error, and each member's `input` is streamed as one complete `input_json_delta`.